**We deleted our Linked billing app last month and now want it back. I assumed we could reuse the old client ID and our customers' spending limits would still be there. Is that right?**

It isn't. Once a Linked billing app (Claude Platform OAuth, beta) is deleted, offering the feature again means creating a new app in the Claude Console. That app gets a different client ID, and each customer has to link their organization to it.

The replacement also begins in testing, the stage in which only people on its **Test users** list can link, so you need to publish it before other customers can connect. Spend caps, the monthly limits on what you can bill each customer, don't transfer from the deleted app to the new one.